**`PreSkillShellCommand` (Claude Code hook event)**

`PreSkillShellCommand` is a hook event added in Claude Code 2.1.332. A hook on this event can refuse the inline shell commands of a skill or a command at the moment that skill or command loads. It carries a compatibility warning: on Claude Code 2.1.331 and older, a settings file that names `PreSkillShellCommand` causes a dialog to open at start.